Claude's new memory experience and its legacy memory experience can be told apart in Settings. The new experience shows **Settings > Memory**, or, in the updated Settings layout, a **Memory from chats** setting under **Settings > Your Claude**. The legacy experience shows **Memory** inside **Settings > Capabilities**, or, in the updated layout, a setting named **Generate memory from chat history**. Only a small number of Team and Enterprise organizations are still on the legacy version.